**I tried guessing the URL for federation issuers from the Rust method chain and wrote `/v1/organizations/federation/issuers`. What does the Anthropic SDK actually call?**

The path uses an underscore: `/v1/organizations/federation_issuers`. In the Anthropic Rust SDK (anthropic-sdk-rust), the beta group `client.beta().organization().federation().issuers()` maps to it like this:

| Method | Endpoint |
| --- | --- |
| `create(IssuerCreateParams)` | `POST /v1/organizations/federation_issuers` |
| `list(IssuerListParams)` | `GET /v1/organizations/federation_issuers` |
| `retrieve(IssuerRetrieveParams)` | `GET /v1/organizations/federation_issuers/{federation_issuer_id}` |
| `update(IssuerUpdateParams)` | `POST /v1/organizations/federation_issuers/{federation_issuer_id}` |
| `archive(IssuerArchiveParams)` | `POST /v1/organizations/federation_issuers/{federation_issuer_id}/archive` |

Awaiting `list` returns `Page<BetaFederationIssuer>`, and awaiting `create`, `retrieve`, `update` or `archive` returns one `BetaFederationIssuer`. The group has no delete method, so a federation issuer can be archived through these calls but not deleted.